The `hosts` field of a Claude Tag rule event lists the hosts of a Bundle's domain entry after the change. It appears in the Activity Feed events `ccr_agent_proxy_rule_created` and `ccr_agent_proxy_rule_updated`, next to `hosts_truncated`, which is `true` when a long list was cut. If the organization uses a customer-managed encryption key, or couldn't be checked for one, `hosts` is empty whatever the change was. The Claude Tag API is in beta and available to Claude Enterprise organizations only.